**Handling UI threading with the Zoom Video SDK on Windows**

How a Zoom Video SDK app on Windows handles UI threading follows from the framework it is built with, according to the UI guide in the partner-built Zoom plugin's video-sdk skill. A WPF project relies on `Dispatcher`. If the project is WinForms, the mechanism is `InvokeRequired` instead. Native C++ apps written against Win32 use neither of those and leave UI threading to the Win32 message loop.